The `reg-gap-analysis` skill in Anthropic's claude-for-legal AI Governance plugin tags citations that come from model knowledge in three tiers rather than with one blanket "verify" label. `[settled]` marks stable, well-known references unlikely to have changed, such as GDPR Art. 22, Regulation (EU) 2024/1689 as the EU AI Act, and the Colorado AI Act as C.R.S. § 6-1-1701 et seq.; these still get verified before filing, at lower priority. `[verify]` covers items like delegated or implementing acts, regulator guidance, standards, enforcement actions, case holdings, thresholds, effective dates and phase-in provisions. `[verify-pinpoint]` is reserved for pinpoint citations.